On a busy Claude Code artifact (a page your session published to claude.ai and watches for comments in v2.1.228 or later), Claude can stop picking up what your co-editors send. The threshold is 60 within an hour, counting comments or thread activations from editors other than you. Past that point, their new comments on the same artifact are skipped until the comments from that hour have aged out. The cap is counted per artifact and concerns other editors' activity.